**Same mode, two channels, different results**

Take two Slack channels where a certain Claude Tag reply mode is unavailable, and send that mode to both. The channel that doesn't store it yet responds with `400`. The channel that already stores it is exempt from that refusal. The two modes covered by this rule are `always_awake` and `thread`, written through the `reply_mode` setting of the Claude Tag API, which is in beta and open to Claude Enterprise organizations only.